Four kinds of work make up the main ways that analysts and deal teams use Claude for research and diligence, in Anthropic's account: building and updating Excel models, handling events overnight, searching the team's own archives, and carrying out deep research, diligence and red-teaming. That list comes from the part of Anthropic's guide "The AI investment firm" titled "Front office: Research and diligence."